"Provisional" and "ready for buyer review" are the two readiness statuses a bid can hold in the supplier-quote-request skill of Claude for Manufacturing. The second applies only when all four prerequisites hold: comparable cost, an approved supplier or named requalification, evidenced delivery, and accepted technical and quality terms. Any other bid is provisional, with what is open named, as in "Valley: provisional, change notification clause not stated". The buyer's approval is a fifth thing. It is recorded only when given and is never counted as a prerequisite for itself.